# How to background a Claude Code conversation with `←` and come back

Pressing `←` in an interactive Claude Code session moves the conversation to the background, where it keeps running without a terminal, and opens agent view. Agent view is the research-preview screen that lists background sessions as rows, and its shortcuts may change.

1. **Check the footer.** Look at the `←` hint in the prompt footer of your regular `claude` session. Version 2.1.205 added a count of background agents that need input, so `← 2 agents` means two are waiting on you. On a third-party provider the count arrived with v2.1.210; before that, those providers showed only `← for agents`.

2. **Press `←`.** If subagents are running at that moment, the version matters. Claude Code v2.1.203 began waiting for them, while earlier releases restarted them after ten seconds.

3. **Find your row.** Version 2.1.210 gave the row you pressed `←` from a bold, undimmed name that stays after the selection moves elsewhere. The same release carried Claude's task list into the background session, where earlier versions dropped it.

4. **Return.** Because you opened agent view with `←`, pressing `Esc` takes you back to that conversation. From a shell, attach by session ID:

```bash
claude attach <id>
```

If the session happens to be restarting, give the command time. In v2.1.205 it began waiting up to about 60 seconds and showing a status line that names the reason, instead of failing.